**Getting a prompt before a push from Claude's JavaScript**

In auto and `bypassPermissions` modes, the JavaScript that Claude writes in Claude Code's experimental Code Mode may run shell commands without stopping to ask. If you want to approve every command beginning with `git push`, put `{"permissions": {"ask": ["Bash(git push *)"]}}` in `~/.claude/settings.json`. The prompt covers the forms of the command that this `ask` rule matches. Check that it works from a repository that has no remote: open a fresh session in auto mode, request `git push origin main`, and expect a prompt.